**"How long will this take?" and who is doing the work**

Put that question to Claude Opus 5.6 about one bug fix or a full roadmap, and it can answer without any added instructions. The answer is approximate, and in most cases it reflects the model performing the work itself. A plan that engineers will execute therefore needs a sentence in the prompt stating that people will do the work before asking for the time estimate.